A language-learning app's backend has its Idira identity ready, but nothing on the Anthropic side recognizes it yet. The developer wants to know what to create and where to click.

For Workload Identity Federation, an Idira Secure Workload Access (SWA) workload needs three Claude Platform resources. The federation issuer registers the SWA issuer URL, the federation rule says which SPIFFE ID gets access, and the service account is what the workload acts as.

A Claude Console wizard creates them:

1. Open the Workload identity page at `platform.claude.com/keys/workload-identity`.
2. Click **Connect workload**.
3. Select **New provider**, then **Custom OIDC**.

After creating the rule, the wizard shows a test snippet. Copy its IDs for the workload's environment variables, such as `ANTHROPIC_FEDERATION_RULE_ID`. The same issuer and rule values apply if you send them to the Admin API instead.